A backend developer on Windows works on a remote server through Claude. After an app update, his security agent blocks a small executable. Last time, IT fixed it by approving the file's hash.

That approval won't last. SSH remote sessions in Claude Desktop on third-party (3P) on Windows use three extra helper programs in the installed app's `resources` folder: `claude-ssh-askpass.exe`, `claude-ssh-broker.exe`, and `claude-ssh-proxy.exe`. Their paths and file hashes both change with each update, so neither should be used for matching.

IT should have the endpoint security software trust the publisher `Anthropic, PBC`. If the software matches certificates instead, IT exports the certificate from the programs' signatures and checks its SHA-1 thumbprint against the listed ones: `60C2D9C51F09822FFF4F194DE9EEDB67451292D1` (issued October 2026) and `0D7581D2C51C59DF686C3000C70BF543F9F6C6CB` (issued October 2025).